**Q: Am I remembering this right, that Montgomery County Food Bank took a week-long report down to half a minute with Claude?**

You are. The Texas food bank reported cutting a monthly reporting spreadsheet from a week of work to 30 seconds. The tools involved were the Claude Fable model and Claude in Excel. Stephanie Arend, the food bank's Data Analytics Manager, was the person who had spent a week putting the spreadsheet together. The figure is the food bank's own result as reported in its Claude customer case study, and it refers to that one monthly spreadsheet.